Two npm installs cover a TypeScript project that both calls Claude on Amazon Bedrock's `bedrock-runtime` endpoint and runs Anthropic's example that lists available models. Listing relies on AWS's own Bedrock client, `@aws-sdk/client-bedrock`. Calling Claude relies on Anthropic's package, held at major version 0 because that is the last one before API version `2026-10-21`, which can produce a 400 error on Claude models numbered 4.6 or lower.

```bash
npm install @aws-sdk/client-bedrock
npm install @anthropic-ai/bedrock-sdk@0
```